**Worked example: moving from Claude for Government Web to Claude Desktop**

Dana has used Claude for Government Web and now has Claude Desktop. She wants her chats and her "Budget briefings" project in the desktop app.

She starts with two checks. Claude Desktop is up to date, and the work email she uses there is the same one she used on the web app.

In Claude Desktop she opens **Settings**, then **Import and export**, and selects **Import**. She selects **Sign in to Claude for Government Web**, then **Sign in**. Claude shows a one-time code and opens a browser tab, where she enters the code and approves the request. Back in Claude, she confirms that the email shown is hers and selects **Fetch export**. When the download ends, she selects **Continue**, reviews what will be added, selects **Import**, reads the report of what came over, and selects **Done**.

Her conversations now sit in the sidebar, and "Budget briefings" is listed under **Projects**. A project that a colleague had shared with her is absent, because projects shared by other people do not come over. The import only copies.

In Claude Desktop, a project keeps ongoing work in one place and holds instructions and folders for Claude to read. Dana's project had instructions, so it shows a notice, and Claude won't follow them until she accepts them. She wants to change a line, so she selects **Review instructions**, edits, and saves. **Use as is** would have accepted them unchanged.

Finally she opens an imported conversation and sends a message. Since it is her first message in that conversation after the import, Claude asks her to confirm, and she selects **Trust and resume**.